**What's the smallest change that turns my existing Python Messages calls into a Claude message thread?**

Add a `thread` field and the beta flag to `client.beta.messages.create(...)`. Message threads are in beta, and you can drive them from an ordinary SDK call, cURL, or the CLI. The first call sends `system` and the full `messages`. The second sends only the new message plus the earlier response's `id`. Use the same `model` and `betas` on both.

```python
first = client.beta.messages.create(
    model="claude-opus-5-6",
    max_tokens=1024,
    system="You are a travel assistant.",
    messages=[{"role": "user", "content": "Plan a day in Lisbon."}],
    thread={"type": "create"},
    betas=["message-threads-2026-08-12"],
)
second = client.beta.messages.create(
    model="claude-opus-5-6",
    max_tokens=1024,
    messages=[{"role": "user", "content": "Add a dinner spot."}],
    thread={"type": "continue", "previous_message_id": first.id},
    betas=["message-threads-2026-08-12"],
)
```